Deploying a profile doesn't guarantee that it manages Claude Desktop's configuration; a profile containing only app-behavior keys is one case where it doesn't. An administrator can test this on the device itself by looking at whether the configuration settings can be changed. Editable settings mean the profile is not managing the configuration, and read-only settings confirm that it is. The place to look is the in-app configuration window under **Developer > Configure Third-Party Inference…**.